After `/clear` in Claude Code, exported OpenTelemetry events show a new `session.id`, yet their ordering number does not drop back to 0. That number belongs to the process rather than the session, so only the start of a new Claude Code process restarts it at 0, and it climbs until that process ends. The attribute holding this per-process count is `event.sequence`.